A database administrator has been asked to help a colleague run Anthropic's fraud-review example. She has two questions: where the example keeps the names of its indexes, and where it looks at which release of the database server it is talking to.

Both answers are in `config.py`, a module of the `mongodb_on_cma` package under `managed_agents/` in the claude-cookbooks repository. The package supplies setup boilerplate for the "Fraud Review Agent with MongoDB Atlas and Claude Managed Agents" cookbook, holding the pieces that the notebook imports. Its `config.py` contains three kinds of things: tunables, index names, and the MongoDB server-version check, which is called `supports_rank_fusion`. She can open that one file to read the index names and search it for `supports_rank_fusion` to find the version check. The code that creates the indexes is in a different module, `tools.py`.